**Recovering items missing from an early Claude Desktop migration**

Users whose devices moved to the Enterprise Admin Console on a Claude Desktop release older than 5.11492.0 may lack some of their earlier work. Updating the app can restore part of it, not necessarily all. Each recoverable item arrives when the device first starts the release that brings it, or any later release. None of this happens unless automatic import is on. Before enabling it for this purpose, admins should know that it also migrates every device that hasn't migrated so far. The control is the console switch named **Automatically import earlier third-party sessions**.